`"thinking.type.disabled" is not supported for this model. ...` is the 400 message that Claude Opus 5.5 returns for `thinking: {type: "disabled"}`. The budget form, `{type: "enabled", budget_tokens: N}`, gets the same message with `"thinking.type.enabled"`. Both fail at every effort level. The fix is to drop `thinking` and lower `output_config.effort`:

```json
{
  "model": "claude-opus-5-5",
  "max_tokens": 1024,
  "output_config": {"effort": "low"},
  "messages": [{"role": "user", "content": "Name the capital of Peru."}]
}
```

Fable 5/5.1/5.2 and Mythos 5/5.1/5.2 also reject `disabled` at any effort; for them, omit the `thinking` parameter entirely.